A mobile developer hears that his employer is about to limit the office network to approved Claude accounts. He maintains a weekend side project with a personal API key from his home connection, and he wonders whether it will break or need new authentication code.

The employer is enabling Tenant Restrictions, a feature for Enterprise plans and Console organizations in which the corporate proxy injects an `anthropic-allowed-org-ids` header. The feature is backward compatible. Networks without Tenant Restrictions configured see no impact, standard authentication continues on unmanaged networks, and existing API key authentication remains unchanged. His project keeps working from home with the same key and the same code. On the restricted office network the outcome differs: a request from an organization missing from the allowlist receives a 403 error with the code `tenant_restriction_violation`.